`/goal`, the Claude Code command that keeps Claude looping until a stated completion condition is true, comes with an overlay that is visible while the work proceeds. The overlay reports three things: elapsed time, turns, and tokens. A user who has entered `/goal the tests pass`, for instance, can read from it how long Claude has been working, how many turns it has taken, and how many tokens it has used.